An estimator who wants to know how far a machine-hours figure could move needs the spread and also where each end of it came from. Low, expected and high values, given separately for setup and for run, meet that need when each value is labelled with its origin. Keeping them to the internal cost sheet means the customer never sees them. This is how ranges are handled by the hours ladder, the reference that ranks hours evidence per operation in the Claude for Manufacturing plugin's quote-build skill.